**Q: I keep mixing up the 5-minute and the 20-minute limits in self-hosted Claude Managed Agents. Which one matters for which model gateway problem?**

The 20-minute default belongs to `limits.model_call_timeout`, the number to use when replies don't stream. The read timeouts of your model gateway and its proxies should match it.

The 5-minute default belongs to `limits.stream_idle_timeout`, and it comes into play when replies stream. If the gateway buffers a reply, meaning it holds the output back instead of passing it along, and the hold outlasts that limit, your server retries until the turn fails. Each of those attempts might be billed.

Both figures are defaults, so work from your server's own values if you changed them.